An independent developer has built a meditation app and has no competing websites to track. Her rivals live on phones, and she wants to know if a plugin known for web data has anything for her.

It has two tools. The Similarweb plugin for Claude, whose Claude marketplace listing describes it as "Real time web, mobile app, and market data," includes these mobile app tools:

```
get-app-engagement-installs-penetration
get-app-app-store-rank
```

The first name refers to engagement, installs, and penetration, and the second refers to app store rank. They are the only two of the plugin's 22 listed tools that start with get-app-. The listing says users can research any website or app with Similarweb's market intelligence data, so she could add the plugin to Claude and ask about a rival meditation app in a simple prompt.